**Q: Last I knew, giving a Managed Agents agent access to a CLI that needs a token meant proxying every call through my own code. Still the recommended route?**

Not as the first choice in cloud environments. There, the first-class answer in Claude Managed Agents is now a vault credential of type `environment_variable`. The agent's shell sees only an opaque placeholder, and the real secret is substituted at egress, as the request leaves. That covers third-party APIs and CLIs that need a secret.

The exception to check is where the session runs: self-hosted sandboxes do not yet support these env-var credentials. In that case, or when the client rejects the placeholder through local format validation, running the authenticated call in your own process through a custom tool remains the pattern to use.